**Green locally, red in CI: a hermeticity bug as shown in the oncall-kit fixtures**

A test is hermetic when its outcome depends only on inputs it controls. One way to break that property is to read the wall clock, the real current time, during the test. Such a test can pass on a developer's machine and still fail in continuous integration (CI).

Anthropic's On-Call Kit (`anthropics/oncall-kit`) uses this failure as the cause in one of its sample incidents. The thread, INC-2006, is stored at `test-fixtures/corpus/threads/INC-2006.md` and is explicitly labeled a fictional test fixture, so it illustrates a pattern and reports no real outage. Its diagnosis reads:

> root cause: hermeticity bug: test read wall-clock, green local red CI.

**How the sample reaches that diagnosis**

After the `ci-failure-rate` alert fires, the fictional responder, Mel Ortiz, makes three checks before stating a cause:

| Order | Check | Where Mel looks |
|---|---|---|
| 1 | Scope of the failures | Failure rate per pipeline for 6 hours against yesterday, via `sum(ci.test.failures) by (pipeline)` |
| 2 | Recent changes | The releases feed and merges to `ci/` paths within the last 2 hours |
| 3 | The failure itself | One full failure log from the log store, read beyond its summary |

**What happens after the diagnosis**

The fix recorded in the thread is a handoff: "routed to test owner." The last message, marked +30m, reports that metrics have returned to baseline, and the incident is resolved at that point.